**Q: How can my Claude Managed Agent find past cases that mean roughly the same thing as a new one, without matching other open cases?**

Use vector search with a status filter, as the Claude Cookbook's MongoDB Atlas example for Claude Managed Agents does. Its Python builder `build_vector_pipeline` returns an aggregation pipeline whose `$vectorSearch` stage finds the documents with embeddings nearest the query vector, which gives semantic recall. The stage also filters on the `status` field, so only decided cases come back and a pending case finds decided precedents:

```python
{
    "$vectorSearch": {
        "index": vector_index,
        "path": "embedding",
        "queryVector": qvec,
        "numCandidates": candidates or max(50, limit * 10),
        "limit": limit,
        "filter": {"status": {"$in": list(status_in)}},
    }
}
```

The `status_in` argument defaults to `DECIDED_STATUSES`, and `qvec` is the query embedding.